Two to three weeks of manual work were once needed to launch one new language on a merchant's Shopify store, with people coordinating translations, verifying internal links and confirming that no content was missed. The conventional machine translation engine in use also translated too literally, and HTML content caused it to make significant errors. These were the limits of the first version of Reversia, the e-commerce translation platform that later moved to Claude.